**My understanding is that the early UTMB review with Qualified Health's platform flagged dozens of heart failure patients, and cardiologists took it from there. Do I have that straight?**

Yes, that matches what Anthropic's customer story reports. During the initial wave of review at the University of Texas Medical Branch (UTMB), Qualified Health's Claude-powered platform surfaced dozens of heart failure patients with opportunities for evidence-based improvement in medication management. Cardiologists could then validate those findings and notify the patients' care teams. The platform, which Qualified Health built with Claude Sonnet 4.5, did the identifying, while the confirmation step belonged to the physicians. The story gives the count only as "dozens" for that first wave.